**`externalEditorContext`**

`externalEditorContext` is a Claude Code setting that shows Claude's last response as comments when you press Ctrl+G to edit. Its scope is `Global config`, so it lives in `~/.claude.json`. It belongs to the short group of keys that Claude Code keeps in that file instead of in a `settings.json` file.